**Claude waits on Code Mode code after picking a session from the resume list**

*I haven't updated Claude Code in a while. I chose a session from the `claude --resume` list, and now Claude blocks on long-running code instead of backgrounding it. What gives?*

Check your version first. Before v2.1.328, a session selected from that list can leave Claude waiting on code from Code Mode, the experimental feature where Claude's JavaScript makes the tool calls. You have two options:

* Exit, update Claude Code, and repeat the same `claude --resume` command with Code Mode on.
* Keep your current version, and swap `--resume` for `--continue` in the command.

Should Claude go on waiting even after you update, open a new session in auto mode.